A weather-data hobbyist wants an agent to write and run analysis code, but not on her laptop, and she has no wish to maintain a server for it.

Claude Managed Agents (beta) settles where code runs through an environment, which defines the sandbox for the agent. Choosing the `cloud` type gives an Anthropic-managed sandbox. In the Python SDK:

```python
from anthropic import Anthropic

client = Anthropic()

environment = client.beta.environments.create(
    name="quickstart-env",
    config={
        "type": "cloud",
        "networking": {"type": "limited", "allow_package_managers": True},
    },
)

print(f"Environment ID: {environment.id}")
```

Inside `config`, the outer `type` picks the kind of sandbox and `networking` describes network access. Here it is `limited`, with public package registries and code hosts reachable. The printed ID is used later when starting a session. A developer who wants tools to run on their own infrastructure has another option, the self-hosted sandbox.